`model_request_failed_error` is the type of `session.error` event that a self-hosted Claude Managed Agents server produces when the `oauth_exchange` supplier can't get a short-lived model gateway token because your assertion callback or your OAuth token endpoint failed. The turn ends with that event, and the session stays usable. To learn the reason for the failure, search the server log for a line that contains `credential supplier failed`.